Two years ago, an engineering manager at a utility shelved an overhaul of the billing software because it looked too complicated and too risky for her small team. A developer now asks her what has changed enough to reopen it.

Anthropic's Code Modernization Playbook points to recent advances in agentic coding tools. It says these advances let development teams tackle modernization projects that were previously deemed too complex, risky or resource-intensive. The playbook explains how the tools work: they embed powerful coding models directly into development workflows. That gives them deep awareness of the codebase, along with the ability to securely edit files and run commands directly in existing development environments. On the playbook's account, the manager's team could use such a tool in the development environment it already has.